**I'm writing an export script for user analytics. Do I page through the results with page numbers?**

No, pagination on the Claude API's List User Activity endpoint (`GET /v1/organizations/analytics/users`, for Claude Enterprise organizations using a key with the `read:analytics` scope) is cursor-based. Every response has two top-level fields. `data` is an array of user activity rows, and `next_page` is a cursor string that points to the following page.

```json
{
  "data": [],
  "next_page": null
}
```

The cursor is opaque, so your script should treat it as a token and avoid parsing it or doing arithmetic on it. When `next_page` comes back as null, as in the trimmed shape above, no more results remain and the export loop can stop.